**Q: Two Entra app registrations here, one for the OAuth client and one for the API. Which gets the MCP server URL to fix AADSTS9010010 with Claude?**

The API registration. Open the Microsoft Entra admin center at https://entra.microsoft.com and choose the app registration that represents your protected API. That is where you register the MCP server URL as an Application ID URI. The client registration is the wrong place for it. Entra raises `AADSTS9010010` because the `resource` value Claude sends, which is your MCP server URL including its path, doesn't match any Application ID URI on the app, and Entra issues the token when the value is listed on the registration for the protected API.